**Q: I just started on a team that uses Rave EDC, and I keep digging through Medidata's docs for basic answers. A colleague mentioned I could ask through Claude instead. Is there really a way to do that?**

There is. Medidata's plugin in the Claude marketplace includes a tool called Platform Help, one of the two kinds of tools that Medidata's MCP provides. Platform Help lets users query Medidata's platform documentation for answers about Medidata products. The listing names Rave EDC, Data Connect, and Clinical Data Studio as examples, so questions about Rave EDC fall within its scope. The answers come from Medidata's platform documentation. Choosing clinical trial sites is the job of the other tool, Predictive Site Ranking.